Document management, launch trackers, eDiscovery, case management and regulatory feeds are outside systems that certain features of a legal workflow plugin can draw on. In Anthropic's claude-for-legal repository on GitHub, those five integration types are referenced by some features of the Product Counsel plugin, whose directory and command prefix is `product-legal`. The plugin ships without them; they have to come from the user's own environment.